The closing stages of the measured search, the eval-based comparison of latency changes for a Claude API workload, do three things. They select two results: the best at no more than today's cost and the best within the cost limit per task. They remove each kept change once, which shows that change's share. They then re-run both results in a fresh pass over the tasks. The report carries the numbers from that fresh pass, and the decision belongs to the user.